**Q: Our CMMS isn't one of the systems Claude for Manufacturing supports. Does setup just ignore it, or do we get told what our choices are?**

A: You get the choices in Step 12, Connector options, of the `onboarding` skill. It runs once, after the gaps list of missing items, and covers every system you named in Step 1 that is not among the four supported connectors: Microsoft 365, Oracle NetSuite, Infor M3 and Autodesk Fusion. The result is a single table with four columns: System, What exists, Route and Next step. Claude is told to follow the procedure in `reference/connector-options.md` to build it. The table reports options only, and no connection is attempted.